**Q: What's the max number of teammates in a Claude Code agent team?**

Claude Code sets no hard limit on the number of teammates. In an agent team, one session acts as the lead and coordinates other Claude Code instances, called teammates. The feature is experimental and stays off until you set `CLAUDE_CODE_EXPERIMENTAL_AGENT_TEAMS=1`.

Three practical constraints limit the useful size. First, token costs scale linearly, because every teammate has its own context window and consumes tokens independently. Second, coordination overhead rises as you add teammates: there is more communication, more task coordination, and more potential for conflicts. Third, returns diminish, so past a certain point extra teammates don't speed up the work in proportion to their number.